**Q: Zoom Meeting SDK on Android: init is fine, join dies instantly. Where do I look?**

Three places, according to the Android troubleshooting guide in the partner-built Zoom plugin for Claude (GitHub repository anthropics/knowledge-work-plugins). Start with the signature and the role: verify that the signature is fresh and that the role is correct. Next, confirm that the meeting number and passcode you pass in are exact values. Finally, check that your auth path lines up with the way you enter the meeting, which means matching the join or start path, attendee versus host. The guide files these checks under the heading "Init succeeds, join fails immediately."